**`BetaAnalyticsProductFilter`**

`BetaAnalyticsProductFilter` is a type in the Claude API's beta organization Analytics reference. It enumerates the publicly documented product surfaces and has 10 values in total. Three of them are `"chat"`, `"chat_cowork_unified"` and `"claude-tag"`. The value `claude-tag`, written with a hyphen, stands for Claude Tag, which is the Claude product in Slack.

```
BetaAnalyticsProductFilter = "chat" or "chat_cowork_unified" or "claude-tag" or 7 more
```